Rafael runs IT for a company whose divisions each have their own organization beneath a single parent. He wants one overview of the Artifacts those divisions own, without querying division by division.

The Claude Compliance API provides this through List Code Artifacts:

```
GET /v1/compliance/apps/code/artifacts
```

It lists Artifacts owned by organizations under the parent organization, and the path takes no organization ID. Related routes act on a single Artifact by its `artifact_id`: `GET /v1/compliance/apps/code/artifacts/{artifact_id}/content` streams the current content, and `DELETE /v1/compliance/apps/code/artifacts/{artifact_id}` permanently deletes the Artifact and all its versions. If Rafael also wants to see which organizations sit under the parent, `GET /v1/compliance/organizations` lists them.